A document-management app calls `client.beta.files` in the Python SDK. After an upgrade to version 1.2.0, its parsing code receives responses shaped differently from what it was written for.

This is an intended change from August 27, 2026. `client.beta.files` and `client.beta.skills` stopped sending the `files-api-2025-04-14` and `skills-2025-10-02` beta headers, and they now return the same shapes as `client.files` and `client.skills`. The change shipped in these releases:

- Python SDK 1.2.0
- TypeScript SDK 0.122.0
- Go SDK 1.68.0
- Java SDK 2.59.0
- Ruby SDK 1.67.0
- C# SDK 12.44.0

The fix is to update the parsing code to the shapes that `client.files` returns. The older shapes haven't disappeared: a request that still sends the beta header keeps receiving the beta shape. That also explains why a separate script that sets `files-api-2025-04-14` by hand sees no difference.